An ERP analyst is mapping shop records into defect reports and needs to know which header details must always be present and which can be empty. The NCR contract in Anthropic's claude-for-manufacturing plugin lists them for each nonconformance report (NCR). The required identification fields are `contract_version`, `ncr_ref`, `site`, `part_number` / `part_number_verbatim`, `found_by`, `found_at` (a timestamp with zone) and `disposition_pending`, a boolean that stays true until a disposition is decided elsewhere. Four entries are marked "Degrades" and typed as string or null: `part_revision`, the revision the part was found against; `production_wo` / `production_wo_verbatim`; `lot_number` / `lot_number_verbatim`, which drives traceability scope; and `operation`, the routing step where the issue was found. A record with no lot number can therefore carry null in that field, while one with no site lacks a required value.